A `marketplace_id` passed to the Claude Enterprise Plugins API must start with `marketplace_`, as in `marketplace_01VbNcMxZaSdFgHjKlQwErTy`. Without that prefix the request returns `400`. With the prefix, two different problems share a single status: an ID that does not resolve returns `404`, and an ID belonging to another organization also returns `404`. The status code alone does not reveal which of those two cases occurred.